**Skill scanning before Claude Desktop 20.3155.0**

Skill scanning in versions of Claude Desktop on third-party (3P) earlier than 20.3155.0 blocks any skill that holds a file the scan can't open. Those files include compiled programs, Word, Excel, and PowerPoint files, databases, and archives such as `.tar.gz`. On these older versions, with scanning turned on, the app doesn't save such a skill at all. Version 20.3155.0 and later versions do save it.